To connect a Claude instance to a supported security or compliance partner platform, a Claude customer has two places to look, according to Anthropic's announcement of May 21, 2026. One is the Help Center. The other is the documentation for the Claude Compliance API, the API behind these integrations, which is provided for Claude Enterprise and for the Claude Platform.